**Q: New to Claude for M365. What's the difference between "In files where you've opened Claude" and "In this file"?**

Both sit under **Auto-open Claude** in the add-in's settings. **In this file** shows the file's `Office.AutoShowTaskpaneWithDocument` value, which asks Office to open the Claude pane with the document. **In files where you've opened Claude** decides what happens when the chat first opens in a file that has no such value yet:

- When it is on, the add-in stores `true`, and **In this file** starts on.
- When it is off, the value stays unset, and **In this file** starts off. The add-in still writes `claude.fileId`, the random identifier it uses to recognize the file.

A file that already holds a value keeps it, whatever this switch says.